Scanning chat text for a signature line is the workaround that a developer at an orchestra's back office uses to guess who sent a request to Claude. It misses most of them.

Inference hooks, for Claude Enterprise organizations only, state the principal directly. The AI security server, the HTTPS service that returns allow or deny verdicts, reads `actor` from the prompt frame:

```json
{
  "type": "user",
  "id": "user_01AbCdEfGhIjKlMnOpQrStUv",
  "email_address": "alice@example.com",
  "groups": [{ "name": "Finance" }]
}
```

The `id` is a tagged identifier that is stable across requests for the same account, which makes it the value to key on. Each of `id`, `email_address` and `groups` can be null, so the code needs a branch for missing values. The object is discriminated on `type`, which is `"user"` here, and new values may appear.